**`org_limit` is `null` on one of my workspace's limits. Does that mean the workspace's limit failed to load?**

It doesn't. In the Claude API's beta List Workspace Rate Limits response (`GET /v1/organizations/workspaces/{workspace_id}/rate_limits`), `org_limit` is a reference field. It shows the organization-level value for the same limiter type as the item it sits in, such as `requests_per_minute`, so you can see it next to the workspace's number. A `null` there means the organization has no limit configured for that limiter type. The workspace's own number is in the separate `value` field. Because `org_limit` is typed as a number or `null`, code that compares it with `value` should handle the `null` case.